Quality, cost, and latency measured on your own tasks are the basis for deciding how much thinking to request from Claude Opus 5.6. A level carried over from a previous Claude model may not fit, because identical level names correspond to different amounts of thinking across models. The recommended test covers several levels and starts from `medium`. The control being tested is effort, sent in the Messages API as `output_config.effort`.